**`thenApplyAsync` and `streamHandlerExecutor` sit outside the completion executor**

`thenApplyAsync`, like other `CompletableFuture` methods whose names end in `Async`, does not use the completion executor of an Anthropic Java SDK client. That executor is the one that starts async requests, processes responses and runs callbacks chained with methods like `thenApply`. The second exception concerns streaming. Handlers for async streams, which receive response chunks as they arrive, run on a separate executor called `streamHandlerExecutor`.